**Service principal for Microsoft Foundry on self-hosted Claude Managed Agents: which env vars, and what access does it need?**

Set `AZURE_TENANT_ID`, `AZURE_CLIENT_ID`, and `AZURE_CLIENT_SECRET` in the server's environment, and leave `ANTHROPIC_FOUNDRY_API_KEY` unset. The absence of that key is what makes a server with `inference.provider: foundry` obtain a Microsoft Entra ID token.

For access, assign the service principal an Azure role on the Foundry resource that allows calls to its model deployments.

A service principal is one of three identity types the server can get a token for. The others are a workload identity on Azure Kubernetes Service and a managed identity, and they need the same kind of role. On Kubernetes the server chart passes no Azure variables, so use workload identity there.